**True or false: four claims about the Anthropic Go SDK**

*"A typed SDK can only send the fields its structs declare."* False. The Anthropic Go SDK, a client for the Claude API, is typed around the documented API, yet a JSON request body can carry more. One route is the `option.WithJSONSet()` request option, passed along with the call. The other is the `SetExtraFields` method on the params struct. Either adds an undocumented field to the body.

*"After a response is decoded into a struct, the original JSON is out of reach."* False. With `message` holding the result of `client.Messages.New()`, three calls return raw JSON as a string:

```go
message.RawJSON()                          // the complete response
message.JSON.ID.Raw()                      // a property the struct defines
message.JSON.ExtraFields["my_field"].Raw() // a property the struct lacks
```

Here `my_field` stands in for the name of whatever property is wanted.

*"The SDK always uses the newest Claude API version."* False. The API version follows the SDK's major version. Requests use whichever API version was current when that major version came out, so an application on an older major version keeps that major version's API version even after a newer one appears.

*"A minor release can never break my build."* False, though such breaks are the exception. The package generally keeps to the conventions of SemVer 2.0.0 (Semantic Versioning), and backward compatibility is taken seriously so that upgrades go smoothly. A backward-incompatible change may still ship under a minor version number when it isn't expected to touch the vast majority of users in practice.